**Q: Owkin's connector for Claude works on pathology slides from TCGA, right? Which agent does that?**

Yes, that matches how Owkin describes it. According to Owkin's listing in the Claude marketplace, the Owkin connector currently powers an agent called HistoPLUS. Its input is H&E slides from the TCGA database, and the listing says HistoPLUS transforms those slides into "granular, queryable insights." Note the word "currently": HistoPLUS is the agent that the listing names as running on the connector at present. TCGA is the database that Owkin names as the origin of the slides.